**How to prepare alternatives for a design review in Claude Design**

Claude Design lays a design out on a canvas that opens beside the conversation and can be panned and zoomed. Each screen gets an artboard of its own on the canvas, and that arrangement is useful when reviewers must choose between approaches.

**Step 1: request one artboard per approach.** State this in the prompt so that the options can be compared side by side. For a checkout:

> "Create two versions of this checkout flow on separate artboards, one single-page and one multi-step, so I can compare them in a design review."

The same pattern handles three options:

> "Show me three different layouts for a user profile page: one card-based, one with a left sidebar, and one with top tab navigation. Put each on its own artboard."

**Step 2: look across the canvas.** Zoom out to see the alternatives next to each other, then pan and zoom in to inspect each one.

**Step 3: verify the facts.** A checkout shows prices, and Claude may not have your real pricing. When a fact is missing, Claude may ask you for it or may fill the gap with an assumption. Always review the work and check such details before the design goes to anyone else.

**Step 4: share it.** The design is saved under Artifacts, where you can find it again. Your reviewers can't open it until you share it, so do that ahead of the meeting and after the check in step 3.